An auction house's lot-description drafter trades its machine identity for a temporary pass to the Claude API. Its operator wants that pass limited to ten minutes and has been looking at the identity system's expiry setting.

That setting governs a different token. With Idira Secure Workload Access (SWA), the workload first receives a JWT-SVID, a short-lived JWT carrying its SPIFFE ID. The trust domain's `jwt.token_ttl` should be `3600` seconds or less, since Anthropic rejects longer-lived JWT-SVIDs by default. Workload Identity Federation then exchanges the JWT-SVID for an Anthropic access token.

To limit how long that access token lasts, set `token_lifetime_seconds` on the federation rule. Ten minutes looks like this:

```json
"oauth_scope": "workspace:developer",
"token_lifetime_seconds": 600
```

The field is a limit, and it isn't the only thing that can constrain the access token's lifetime.